# Questions and answers: annuities, copyrights, domains and uncovered jurisdictions

These answers give the position of the portfolio skill in the `ip-legal` plugin of Anthropic's claude-for-legal repository, which tracks IP deadlines in a register file. Its rules reflect public requirements as of its build date, and it asks that computed dates be confirmed with the relevant registry.

**When are annuities due on EPO and national patents?**
Typically once a year, running from filing or from national phase entry. The skill does not treat this as uniform. It says national rules vary and that each jurisdiction needs confirming.

**What happens with an asset in a jurisdiction the skill doesn't list?**
The maintenance mechanic for that jurisdiction is written into the `custom_rules` block of the register. The report then surfaces the asset as `agent_managed`, and its status is confirmed with the foreign associate instead of being calculated by a skill that doesn't understand the local rule.

**Does a US copyright need upkeep?**
Not if the work was created in 1978 or later. Works from before 1978 may have had renewal obligations. The skill flags an asset for attorney review when it pre-dates 1964, and it remarks that such assets are rarely in scope for modern portfolios.

**How do domain renewals run?**
A domain renews annually or for several years at a time, depending on the registrar. The typical sequence after a missed renewal is a 30-day grace period, then a redemption period of about 30 days at a high fee, and then the domain drops.

**Does that make a missed domain renewal low-risk?**
The skill warns otherwise: "A domain that expires can be sniped within the hour."